At a property management firm, every outbound call from the PHP tenant portal passes through a company proxy that wants its own bearer token. The Claude API behind the proxy still needs an API key. The old code passed both to the client constructor.

In v1 of the Anthropic PHP SDK (API version `2026-10-21`), that constructor call throws `\InvalidArgumentException`, because `Anthropic\Client` takes at most one of `apiKey`, `authToken`, or `credentials`. The two values now travel by different routes. The proxy's token goes in as the client's credential:

```php
$client = new Client(authToken: $token);
```

The API key is added as an `X-Api-Key` header in a middleware. One change is needed on the proxy as well: it must remove its `Authorization` header before it forwards the request, since the Claude API expects one credential for each request.